No averages or other metrics should be calculated from a fresh eval runner for a Claude app until someone has read a row that it wrote. Getting that row takes a single execution. When cases are expensive, a handful of inputs is enough, and when they are cheap the whole set can go through. The written row is what gets examined, in addition to the score shown on screen. In the claude-api skill's build-eval workflow this one-time run is the pilot.